An engineering lead, Rebecca, is planning a Python MCP server that will start with two tools and grow to many more. Her draft schedule has the team building a complete client application first, purely so that there is something to test the server against.

That step can come out of the plan. The MCP Inspector, a browser-based tester included in the Python MCP SDK, removes the need to wire a server into a full application just to test basic functionality. This makes development much faster and more reliable, and the inspector becomes essential as MCP servers grow more complex.

Her developers activate the Python environment, run `mcp dev mcp_server.py` and open the local URL, typically on port 6277, to run tools directly. Their machines need Node.js 22.19 or later for version 2 of the inspector, which that command now starts.